**Does Claude Code's session count include only conversations?**

*I've been treating `claude_code.session.count` as "number of chats our developers had." A colleague says that's off. Why?*

Your colleague is right. This OpenTelemetry metric goes up at the start of every session, and its `start_type` attribute records how the session began: `"fresh"`, `"resume"`, `"continue"`, or `"agents_view"`. The last value isn't a conversation. It marks the `claude agents` dashboard process, a local UI that the user launches. To chart conversational sessions, filter out data points where `start_type` is `"agents_view"`; to see how often people open that dashboard, filter for it instead. The other three values let you break the remaining sessions down by how they started.